**`provider_config.gcp.bucket_name`**

`provider_config.gcp.bucket_name` is an optional string on the `anthropic_beta_external_storage` resource of the Anthropic Terraform provider. It holds the name of the Google Cloud Storage bucket, written without the `gs://` prefix. A valid name has 3 to 63 characters, uses only lower-case letters, digits and hyphens, and starts and ends with a letter or digit. Two more limits apply: the name can't start with `goog`, and it can't contain `google`.

```terraform
gcp = {
  bucket_name = "acme-safety-retention"
}
```